**Q: I'm tidying up our playbook for the commercial-legal plugin. How should I sort our stances on SaaS terms, and what if I never get around to it?**

Sort them into three groups. The saas-msa-review skill in Anthropic's claude-for-legal repository says that the `SaaS positions` section of `~/.claude/plugins/config/claude-for-legal/commercial-legal/CLAUDE.md` should distinguish between terms the team will always push on, terms it fights over only for material deals, and terms it lets slide. The skill has Claude rely on those distinctions to choose which battles to pick when it reviews a subscription agreement. If your playbook doesn't draw those lines, the skill tells Claude to ask.